**Nine tools for crypto futures data in Claude**

Futures data on digital assets is served by nine tools in a Claude marketplace connector. Five of them are `fetch_futures_instruments`, `fetch_futures_tick`, `fetch_futures_ohlcv`, `fetch_futures_orderbook` and `fetch_futures_trades`. The other four form two pairs: `fetch_futures_oi_tick` with `fetch_futures_oi_ohlcv`, and `fetch_futures_fr_tick` with `fetch_futures_fr_ohlcv`. The set of nine is part of the CoinDesk Data & Indices Connector, which the marketplace displays under the title "CoinDesk" along with tools for spot markets, indices, options and news.